A job with stages, say a financial model in `.xlsx` and then a written summary of it, cannot run as parallel graded goals inside a single Claude Managed Agents (beta) session. Only one outcome (a rubric-graded goal) runs at any moment. The client defines the model first and holds the summary back until `span.outcome_evaluation_end` reports a terminal result for the model, such as `satisfied`. Then it sends a second `user.define_outcome`. This sequential pattern is called chaining outcomes.